A research librarian who writes a little code wonders whether an AI model could move through an online catalog, enter a query in its search box and pull out the words on the results page. Anthropic's browser-use-demo quickstart shows how, as a learning exercise, through a custom browser tool that lets Claude interact with web browsers. Four of the tool's capabilities match her steps. DOM access reads the structure of a page together with element references, which are identifiers for individual elements. Navigation control browses URLs and manages browser history. Form manipulation sets the values of form inputs directly. Text extraction gets all the text content from a page. These browser actions are implemented as methods in `browser_use_demo/tools/browser.py` using Playwright's async API, so that file is where she can read how each one works.